**Q: We white-label everything, so our customers have no idea which AI vendor is underneath. Doesn't that keep their activity separate from our Claude API organization?**

White-labeling has no effect on attribution. Anthropic ties each Claude API request to the organization that makes the call, which is yours. Customers who use Claude through your product or platform are "end customers" even if they never see the name Claude, and their requests arrive under your organization alongside your own usage. Without user profiles, one end customer's usage can lead to a restriction or a ban on your whole organization. To let Anthropic tell their traffic apart, create a user profile for each end customer and send its ID on every request you make for them.